A consultant at a marketing agency, Devon spends every Friday taking screenshots of campaign charts and pasting them into an email for a client. He assumes the charts are locked to people at his own company, since the client has a different employer.

Devon makes the charts with Claude Data, which builds dashboards, scrolling stories, short videos, and written analyses from connected data and is available on Pro, Max, Ultra, Team, and Enterprise plans. Work made there can go to people outside the creator's organization as well as to colleagues. It starts private, so he opens the item and clicks "Share."

One detail affects what the client sees. Without live sharing, a shared dashboard loads data through each viewer's own connections, and live sharing, a beta feature, is for people within the creator's organization.